The Zoom plugin is a partner-built Claude plugin kept in the anthropics/knowledge-work-plugins GitHub repository, and it helps with planning, building and debugging Zoom integrations. Its zoom-apps-sdk skill contains an example guide titled "Breakout Room Integration", stored at `partner-built/zoom-plugin/skills/zoom-apps-sdk/examples/breakout-rooms.md`. The guide covers three tasks for a Zoom App: detecting breakout rooms, tracking changes as a user moves from room to room, and syncing state across rooms.